**Self-check: four exercises on Managed Agents permissions**

All exercises concern Claude Managed Agents (beta), where permission policies decide which tool calls run.

**1. Write a Python `tools` value that frees the agent toolset but holds bash commands for confirmation.**

```python
tools = [
    {
        "type": "agent_toolset_20260401",
        "default_config": {"permission_policy": {"type": "always_allow"}},
        "configs": [{"name": "bash", "permission_policy": {"type": "always_ask"}}],
    },
]
```

Pass it when creating the agent.

**2. With that configuration, what do the `agent.tool_use` events record?**
A `bash` call shows `evaluated_permission` (the outcome) as `"ask"` and `evaluation` (the policy that produced it) as `{"type": "always_ask"}`. Calls to the toolset's other tools show `"allow"` with `{"type": "always_allow"}`.

**3. The `bash` override changes to `auto`. What outcomes become possible, and how does `evaluation` change?**
The server now allows a call it finds safe, denies one it evaluates as high-risk, and pauses for your approval when it arrives at no determination. The object becomes `{"type": "auto", "evaluated_permission": {"type": ...}}`. The inner `type` mirrors the top-level `evaluated_permission`, so reading either one works. For `ask` and `deny`, a `reason_code` sits beside the inner `type`.

**4. Three events have no `evaluation` object. Their outcomes are `"allow"`, `"ask"`, and `"deny"`. Interpret them.**
The object is omitted in two situations. Events that predate the introduction of `evaluation` never had it, so treat the `"allow"` event as `always_allow` and the `"ask"` event as `always_ask`. The other situation matches the `"deny"` event: when the agent names a tool that isn't enabled in the session, the server rejects the call without evaluating a policy, which leaves no policy to report.